A print shop's developer wants Claude to click through the desktop program that queues large-format jobs. Three questions come up while writing the Claude API request: what to call the tool, where to state the monitor size, and how to withhold actions that the job never needs.

The computer use tool, which lets Claude work a desktop through screenshots and mouse and keyboard actions, is declared as a toolset entry:

```json
{
  "tools": [{ "type": "computer_toolset_20260801" }]
}
```

The `computer_toolset_20260801` entry takes no `name`. It takes no display dimensions either, because coordinates are expressed in the pixel space of the screenshots that the application returns. To withhold an action, the developer turns it off individually through the entry's `configs` field.